A developer on a webinar product for Windows is wiring up a button that turns captions on and off, and he wants each way of failing to be caught.

The Video SDK Windows example on live transcription in the partner-built Zoom plugin (Anthropic's knowledge-work-plugins repository) starts in three guarded stages. It fetches an `IZoomVideoSDKLiveTranscriptionHelper*`, the object that controls transcription, from the SDK pointer `m_sdk` and gives up if it is null. It then asks whether transcription can start. Only after that does it start, counting `ZoomVideoSDKErrors_Success` as success. Condensed, without the example's log lines:

```cpp
m_helper = m_sdk->getLiveTranscriptionHelper();
if (!m_helper) return false;
if (!m_helper->canStartLiveTranscription()) return false;

ZoomVideoSDKErrors err = m_helper->startLiveTranscription();
if (err == ZoomVideoSDKErrors_Success) return true;
return false;
```

For the off position of the button, the same helper's `stopLiveTranscription()` stops transcription.